Chen's ingestion job parses the policy JSON that Claude Code sends with its telemetry. It runs cleanly for most teams but throws parse errors for the one department with a very long rule list.

The job reads `managed_settings.settings`, the redacted settings string that Claude Code v2.1.274 or later adds to the `claude_code.managed_settings_resolved` OpenTelemetry event when `OTEL_LOG_MANAGED_SETTINGS=1`. Claude Code cuts that value at 8 KB of UTF-8, and a cut value isn't valid JSON.

The fix is to check `managed_settings.settings_truncated` before parsing. It accompanies `managed_settings.settings` whenever that attribute is present, and it is `true` when the value was cut and `false` otherwise. Chen parses only when it is `false` and stores cut values as raw text. The flag is emitted as a Boolean, not a string, so his filter must compare against `true` and not against the text `"true"`.